**Moving existing projects to the new version of Claude projects (beta)**

The move to the new version of Claude projects (beta) has started for existing projects of some Pro, Max, and Ultra users. Nothing is lost or deleted. A project's instructions, files, full chat history, and scheduled tasks come with it. Anthropic emails users who have used an existing project within the last 30 days before moving their projects. Other existing projects in chat and Cowork stay on the current version for now and will move as the rollout expands.